**Q: First time trying Claude Fable 5.2. What effort settings exist, and what do I get if I don't pick one?**

Effort is the parameter that controls thinking depth, and Claude Fable 5.2 supports all five levels: `low`, `medium`, `high`, `xhigh`, and `max`. A request that doesn't set one gets the API default, `high`. That default is also the recommended place to begin, since most of the capability gain already shows up at `high`. The two levels above it are for narrower cases: `xhigh` for your hardest long-running coding and agentic work once you've measured an improvement, and `max` for testing the model's ceiling or for rare tasks where time and tokens are no concern.